**Could someone show me a complete test? My Claude Code mod declares a `greeting` value in `userConfig`, and its `/hello` command just replies with it.**

This test sets `greeting` to `yo`, sets a 10-second timeout, runs the command and checks the reply:

```typescript
import { expect, test } from 'claude-code/testing'

test('greets with the configured word', { options: { greeting: 'yo' }, timeoutMs: 10000 }, async ($, on) => {
  const answer = await $.command.run({ command: 'hello', args: '' })
  expect(answer.text).toBe('yo')
})
```

There is no separate step for loading the mod. The first call on `$`, here `$.command.run`, loads it, so its `register` function receives `{ greeting: 'yo' }` plus the manifest's defaults for the other values. `answer` is the object that the mod's `command.run` hook returned. Save the file with a name ending in `.test.ts` in the plugin directory and run `claude plugin test`.